To test whether a Zoom access token works, send `GET https://api.zoom.us/v2/users/me` with the header `Authorization: Bearer $ZOOM_ACCESS_TOKEN` and see whether it succeeds. Two further signs of working OAuth are a JSON response with `access_token` from the token endpoint and a redirect callback that gets both a `code` and a valid `state`. Together these make up the Quick Probes step in the OAuth runbook of the partner-built Zoom plugin for Claude.